A contractor maintaining a training simulator in Unreal Engine has two sets of Zoom documentation open, and they describe the same meeting call differently. He has to decide which one to believe.

The Zoom plugin for Claude, partner-built and published in Anthropic's `knowledge-work-plugins` repository, sets an order in its Meeting SDK reference file `references/unreal.md`. The docs for the wrapper, the Unreal version of Zoom's Meeting SDK that his project uses, come first: "Treat wrapper docs as wrapper behavior source of truth first." The order matters because wrapper behavior can differ from the native platform SDK docs, which the file lists as a common question.

The native Meeting SDK reference comes second, with a condition. He uses it to cross-check base semantics, meaning what a call fundamentally does, where the wrapper notes indicate parity, that is, where they say the wrapper matches the native SDK.